**Interactive UI inside a Claude conversation**

When a user needs to get a meaningful task done through an interactive interface while staying in the flow of a chat with Claude, the thing that shows up in the conversation is an MCP App. Anthropic's design guidelines ask developers to build such an interface as a continuation of the dialogue itself. Designing it as a standalone application displayed next to the chat is the approach to avoid.